**Q: Did anyone at Matillion explain on the record why they went with Claude?**

Julian Wiffen, Chief of AI and Data Science at Matillion, did so in Anthropic's Matillion case study. "The decision to choose Claude was entirely data-driven," he said. He went on to describe the method and the result: "We tested multiple models side by side, and Claude consistently delivered the best results for both accuracy and reliability." By his account, the choice of the model behind Matillion's Maia assistant rested on a direct comparison, with accuracy and reliability as the two qualities he singled out.